**Q: If I'm reading this correctly, `default_config` under `mcp_toolset` in the Bedrock agent data source is the default for every tool from an MCP server, not for one particular tool. Correct?**

Correct. In the Anthropic Terraform provider's `anthropic_beta_bedrock_agent` data source, which retrieves a Managed Agents agent on Amazon Bedrock, `tools.mcp_toolset.default_config` is the resolved default configuration for all tools from an MCP server. It has two read-only attributes: `enabled`, a Boolean, and `permission_policy`, the permission policy for tool execution. There is no `name` attribute in it, unlike the entries of the sibling list `tools.mcp_toolset.configs`. The policy's nested attributes are `always_allow`, `always_ask` and `auto`.